**Seeing why a message style was rejected**

To read the reason in the transcript when a message style is rejected, a Claude Code mod wraps the theme call in `try`/`catch` and logs the error's message. The JavaScript below styles messages in the Desktop app's Code tab, which needs Claude Code v2.1.329 or later:

```javascript
const style = {
  Text: { fontFamily: ['serif'], fontSize: 15, lineHeight: 22 },
  UserMessage: { backgroundColor: '#1d5fd1', color: '#ffffff', radius: [18, 18, 4, 18], padding: 12 },
}

export function register(on) {
  on('session.start', async ($, e, next) => {
    try { await $.theme.set({ style }) } catch (error) { $.ui.log(error.message) }
    return next(e)
  })
}
```

Here `$.ui.log` does the logging, `$.theme.set` applies the style, and both sit in a `session.start` hook.